**How `ToolAnnotations` relates to the MCP SDK class**

`ToolAnnotations` in the Python Agent SDK (`claude_agent_sdk`) extends the MCP SDK's `mcp.types.ToolAnnotations`. What it adds is a `maxResultSizeChars` field, which sets how many characters of a tool's text result Claude Code keeps inline; the typed field requires Python Agent SDK 0.2.140 or later. When annotations are passed to the `tool()` decorator, the Agent SDK accepts either type: its own extended class or the MCP SDK's class.